# Worked example: finding the lowest Anthropic Ruby SDK version for an agent project

**Problem.** A team is building a Ruby research tool that uses both Messages and Managed Agents. What is the oldest release of the Anthropic Ruby SDK that covers everything below?

1. Use `claude-haiku-5-5` and `claude-fable-5-2`.
2. Filter `/v1/models` by lifecycle stage and check for code execution support.
3. Configure Managed Agents with workflows, `url_sources` on `web_fetch`, and an `execution_identity`.
4. Use message threads.
5. Pass `middleware:` to a Bedrock Mantle client in a companion service.

**Working.**

Requirement 1 spans two releases. `claude-haiku-5-5` came in 1.77.0 (2026-10-07), with typed computer and browser toolset tool calls. `claude-fable-5-2` came in 2.7.0 (2026-11-09), as did `claude-mythos-5-2`.

Requirement 2 is met by 1.77.0, which added the lifecycle stage fields and filter, `line` on model objects, and web search and code execution among model capabilities.

Requirement 3 needs 1.79.0 (2026-10-14) for `execution_identity`. The `url_sources` config is older (1.77.0), and so are workflows, which shipped in 1.78.0 (2026-10-09) with multiagent configuration and thread status filtering. The session error types `tool_use_limit_reached_error` and `compaction_limit_reached_error` were added in 2.4.0 (2026-11-02).

Requirement 4 points to 2.2.0 (2026-10-23). That release also introduced usage and cost reports by dimension and labeled the earlier reports legacy.

Requirement 5 needs 2.7.0, when the AWS and Bedrock Mantle clients started accepting `middleware:`.

**Answer.** Version 2.7.0 is the lowest fit. It comes after the Microsoft Foundry client of 2.5.0 (2026-11-04), and it includes parent organization filtering and grouping in the usage and cost reports.